`allowAppleEvents`, the macOS option of Anthropic Sandbox Runtime (srt) that re-enables Apple Events and Launch Services open requests, removes code-execution isolation instead of merely weakening it. Once it is on, a sandboxed command can launch arbitrary applications with no user prompt, and the launched applications run entirely outside the sandbox. It should be enabled only when commands inside the sandbox genuinely need to open URLs or applications.